**The Admin API shows my role as `workspace_restricted_developer`. The Claude Console won't open Managed Agents sessions for me, yet my API key works fine. Misconfigured?**

Nothing is misconfigured. `workspace_restricted_developer` is the Admin API name for Workspace Limited Developer, a role whose limits apply only to the Claude Console interface. In the Console, you cannot open or start sessions, open memory stores or manage deployments for Claude Managed Agents, and you cannot download or delete files on the Files page.

Those limits help keep members from seeing session content by accident, and they aren't a security control. With an API key or `ant auth login`, you have the same access as a Workspace Developer.